To refer to a user's tools without naming a specific product, the files of Anthropic's product-management plugin (in the anthropics/knowledge-work-plugins repository) rely on placeholders of the form `~~category`. Whichever tool the user has connected for a category is the one the placeholder means. A reference to `~~project tracker` could therefore resolve to Jira, to Linear, to Asana, or to some other tracker that offers an MCP server.